`claude update` takes an installed copy of Claude Code to a newer release. The recommended version for use with Claude in Amazon Bedrock, the Messages API served on the `bedrock-mantle` endpoint, is the latest one, so this is the command to run when an installation has fallen behind.

```bash
claude update
```